A paralegal inherits a spreadsheet covering forty office leases, and half the renewal column is empty. She can't tell whether those leases have no renewal clause, have a confusing one, or were never checked.

The tabular-review skill, part of the corporate-legal plugin in Anthropic's claude-for-legal repository, is written to prevent this. It produces a table with one row per document and one column per question, and it tells Claude not to leave a cell blank, on the grounds that a blank cell hides information. Whenever Claude can't produce a positive answer, it has to force one of three explicit states: `not_present` (the document was read and the clause is not there), `unclear` (something is there but can't be classified confidently) or `needs_review` (a human must make the call). Under those rules, each empty renewal cell would carry one of those labels.